Gaps in a feature request, whether about edge cases, error handling, integration points, scope boundaries, design preferences, backward compatibility or performance needs, are supposed to be resolved before any design work begins. Claude is instructed to collect them into one clear, organized list of questions and to hold off on architecture design until the user answers. The step is marked critical and "DO NOT SKIP"; it is Phase 3, Clarifying Questions, of the Feature Development Plugin's `/feature-dev` command in anthropics/claude-plugins-official.